Every runtime change in a Zoom Meeting SDK integration on Electron calls for two actions: rebuilding the integration and smoke testing it, that is, running a quick check of its basic functions. An upgrade of the Electron runtime is one example of such a change. This recommendation is step 3 of the four-step control strategy on the Version Drift troubleshooting page of the partner-built Zoom plugin, found in the GitHub repository anthropics/knowledge-work-plugins.